**How much of an MCP tool result does a self-hosted Claude Managed Agents server keep?**

It stores up to 8 MiB of the result. MCP stands for Model Context Protocol, and MCP servers supply the tools that agents call to work in other systems. The 8 MiB figure describes storage on your self-hosted server, which is a separate matter from what reaches the model: long results are shortened, so the model might read only part of what was stored. The same number marks the refusal point, since responses over 8 MiB are rejected. Lowering `mcp.max_result_bytes` in the MCP server settings makes your server store less.